# Annotated Routing File: One Model, Three ID Strings

A service that reaches Claude Sonnet 5 through several platforms needs only three distinct model ID strings. The YAML file below is the application's own configuration, and its key names are the team's choice. Only the values come from Anthropic.

```yaml
sonnet_5_model_ids:
  claude_api: claude-sonnet-5
  claude_platform_on_aws: claude-sonnet-5
  microsoft_foundry: claude-sonnet-5
  google_cloud_google_managed: claude-sonnet-5
  google_cloud_anthropic_managed: claude-sonnet-5
  amazon_bedrock: anthropic.claude-sonnet-5
  amazon_bedrock_runtime: global.anthropic.claude-sonnet-5

sonnet_5_never_send:
  - temperature
  - top_p
  - top_k
```

**The first five entries.** The Claude API, Claude Platform on AWS, Microsoft Foundry, and both variants of Claude Models on Google Cloud (Google managed and Anthropic managed) share the plain string `claude-sonnet-5`. Claude Platform on AWS deserves a second look: it has AWS in its name, yet it takes the unprefixed ID.

**The two Bedrock entries.** Amazon Bedrock puts `anthropic.` in front of the name. Amazon Bedrock (bedrock-runtime) goes one step further and adds `global.`, which gives `global.anthropic.claude-sonnet-5`.

**The never-send list.** Claude Sonnet 5 answers with a 400 error when a request sets `temperature`, `top_p`, or `top_k`. One of the three is enough to cause the failure. The request builder reads this list and drops those fields entirely before it sends anything to this model.

**What the file omits.** No context window or output ceiling appears here. The Models API lets code query a model's limits and capabilities programmatically, so the service asks it about Claude Sonnet 5 and keeps no hand-typed copy of those numbers.